An operations lead at an advisory firm, Tobias, is writing an internal guide for new hires. The firm uses Wealthbox CRM, and he needs the exact names of what comes in the matching Claude plugin so that staff can tell one piece from another.

The Wealthbox plugin for Claude includes five skills, each aimed at one advisor workflow:

- `document-recommendation-suitability`, for recommendation and suitability records
- `identify-clients-affected-by-change`, for finding clients or prospects likely to be affected by an external change
- `manage-client-service-request`, for tracking a client's service request
- `orchestrate-onboarding-data`, for building a verified onboarding data set
- `prepare-client-meeting`, for a briefing ahead of a client or prospect meeting

Tobias can list these five names in his guide as written, each beside the task that it handles.